`TUNNEL_TOKEN` holds the tunnel token for a Docker Compose deployment of Claude Platform MCP tunnels (research preview), and where its value comes from depends on the install flow. With programmatic access, in which a setup component authenticates through Workload Identity Federation, the value is read from a file. In the manual flow, it is the token you copied from the Claude Console.

```bash
# Programmatic access
export TUNNEL_TOKEN=$(sudo cat data/tunnel-token)

# Manual flow
export TUNNEL_TOKEN='eyJ...'
```